`data/tls.ext` lists the extensions for the proxy's server certificate in the Claude Platform MCP tunnels quickstart (research preview). The certificate `data/tls.crt` has an RSA 2048 key in `data/tls.key`, takes the tunnel domain as its common name, and is signed for 90 days by the developer's certificate authority. On macOS or Linux the steps end with a `chmod`:

```bash
cat > data/tls.ext <<EOF
subjectAltName = DNS:${TUNNEL_DOMAIN},DNS:*.${TUNNEL_DOMAIN}
authorityKeyIdentifier = keyid,issuer
extendedKeyUsage = serverAuth
EOF

openssl req -newkey rsa:2048 -nodes \
  -keyout data/tls.key -out /tmp/server.csr \
  -subj "/CN=${TUNNEL_DOMAIN}"
openssl x509 -req -in /tmp/server.csr \
  -CA data/ca.crt -CAkey data/ca.key -CAcreateserial \
  -out data/tls.crt -days 90 -extfile data/tls.ext

chmod 644 data/tls.key
```